**Required tag keys are invisible to API code**

A required tag key is one that an organization demands on newly created Claude projects, a setting that an organization owner turns on at the tags page, https://claude.ai/admin-settings/tags. The Claude Admin API's beta project tag endpoints never report which keys carry this requirement. That gap matters because an Admin API key with the project tag scopes is allowed to remove a required key's value from a project, so code can delete such a value without any signal from the API that it was required.